**Undoing temporary request changes after a Claude model detour**

Leaving out `role: "system"` messages and adjusting the top-level system prompt and tools for a model that rejects such messages, like Claude Opus 4.7, is a temporary measure. On the Claude API it is safe when that model lacks preserved thinking, because neither the model nor its thinking blocks are checked. The changes must end when the conversation goes back to a model that accepts system messages: restore the complete stored history, the original system prompt, and the original tools. Skipping this risks a 400 error from the prefix check.